The `/pre-meeting` skill in Anthropic's Claude for Financial Advisors plugin never computes or invents a plan probability, a funded status or a Monte Carlo result. Figures from MoneyGuide, the planning platform, are handled by quotation: its own net worth, probability of success and goals go under Planning Opportunities as color, exactly as they came back, and never form a plan section of their own.